Yuki operates agents on small cloud machines with no one at the keyboard. A session sometimes starts a development server or a watcher in the background, goes idle, and leaves those commands running while the machine's memory dwindles. She has been cleaning up with a cron script.

The Claude Agent SDK for TypeScript added a switch for this in release 0.3.340: `CLAUDE_CODE_ENABLE_BG_SHELL_PRESSURE_REAP`. With it set, an idle headless session stops its background commands when memory runs critically low.

The behavior is opt-in and applies under specific conditions: the session is headless, it is idle, and memory is critically low. Yuki sets `CLAUDE_CODE_ENABLE_BG_SHELL_PRESSURE_REAP` for her agents, knowing that a background command may then be stopped under those conditions.